**`--previous` and the `fetch` logs of a sandbox pod**

`--previous` is the retry option when the `fetch` container's logs print no session ID for a `Terminating` pod on self-hosted Claude Managed Agents. Start without it, using the pod's name:

```bash
kubectl -n cma logs cma-sandbox-x7k2p -c fetch | grep "assigned session"
```

If that prints nothing, place the flag after `fetch`:

```bash
kubectl -n cma logs cma-sandbox-x7k2p -c fetch --previous | grep "assigned session"
```

A pod that shows no ID after both attempts is treated as your session's pod.